Several hotel chains subscribe to a guest-messaging platform built on Claude through Amazon Bedrock, and the product team wants to make Anthropic's enterprise safeguards available to each chain as part of the service. A developer starts with the standard Bedrock setup instructions and finds nothing in them about serving other businesses.

Those instructions are meant for an organization that uses Enterprise Frontier Safeguards (EFS) itself. A company that wants to provide EFS to its own customers follows a different guide, titled "Offer Enterprise Frontier Safeguards on Amazon Bedrock", in place of the setup page. The developer should switch to that guide for the hotel chains.

EFS on Amazon Bedrock is in beta. During the beta, some controls and data retention on Bedrock can differ from Anthropic's EFS guide, and AWS can supply the details.